**I pointed a stock tlog-tiles library at our Access Transparency log and realized it can't send Anthropic's headers. Does that mean I'm stuck with the proof endpoints?**

No. The proof endpoints are a convenience, and the hash tiles are the primary interface to the transparency log (in beta). Any tlog-tiles client that supports ECDSA note keys can compute inclusion proofs (an event is in the log) and consistency proofs (the log only grew) from the tiles.

What a generic client lacks is a thin wrapper around its requests. The wrapper sends the `x-api-key` and `anthropic-version` headers. When you use a parent-organization key, it also adds the `organization_id` parameter. Confirm ECDSA note key support in your library first, since computing proofs yourself depends on it.